**The google-merchant-center-reports skill**

google-merchant-center-reports is the reporting skill of the Google Merchant Center by Markifact plugin for Claude. It reports on Google Merchant Center performance through Markifact. The uses named in the plugin's listing include product clicks and impressions, price benchmarks and price suggestions, and best-selling products and brands.